Reveal Tunnel Token, the Claude Admin API endpoint that returns an MCP tunnel's connection token, is called with curl as an empty POST. The endpoint is deprecated: this request works for existing integrations only during the migration window, and new integrations should use `/v1/tunnels` on the Claude API.

```bash
curl https://api.anthropic.com/v1/organizations/tunnels/$TUNNEL_ID/reveal_token \
    -X POST \
    -H 'Content-Length: 0' \
    -H 'anthropic-version: 2026-10-21' \
    -H 'anthropic-beta: mcp-tunnels-2026-05-19' \
    -H "Authorization: Bearer $ANTHROPIC_API_KEY"
```